**Q: What goes into a test case for an Agent Skill eval?**

Three things, and the last is optional:

1. **Prompt.** A realistic user message, the sort of thing a person would actually type.
2. **Expected output.** A human-readable description of what success looks like.
3. **Input files.** Any files the skill needs to work with. Skip this part when the task needs none.

For a skill named `csv-analyzer`, the prompt could ask for the top 3 months by revenue from a sales CSV along with a bar chart. The expected output could read "A bar chart image showing the top 3 months by revenue, with labeled axes and values." The input file would be `evals/files/sales_2025.csv`.